A backend developer wants neither claude.ai connectors nor Remote Control in her Claude Code sessions. Her company's managed settings, which normally override user, project and local files, leave both enabled, and she assumes she's stuck.

She isn't. A few keys restrict a session, and for those Claude Code accepts the restrictive value from a scope that ordinarily can't beat managed settings. Two of them fit her case:

```json
{
  "disableClaudeAiConnectors": true,
  "disableRemoteControl": true
}
```

A `true` for either key is honored from any scope, even where a managed source sets `false`, so `~/.claude/settings.json` works for all her projects. The `disableRemoteControl` exception needs Claude Code v2.1.339 or later. Because any scope counts, a `true` in a project file also holds, for example when a teammate commits `disableClaudeAiConnectors`.